To keep Claude Code working until a stated condition holds, a developer does not have to write a loop. Claude Code already has a mechanism in which the user names the completion condition and a separate fast model tests it after each turn, repeating until the condition is satisfied. This built-in generator/evaluator loop is available in three settings: interactive sessions, runs with `-p`, and Remote Control. The command that starts it is `/goal`.